**I found Anthropic's courses repo on GitHub. What's in it, and does it matter which one I do first?**

The anthropics/courses repository holds five educational courses, and Anthropic suggests taking them in a set order. Anthropic API fundamentals comes first and teaches the essentials of the Claude SDK, such as getting an API key, working with model parameters, writing multimodal prompts and streaming responses. Second is the Prompt engineering interactive tutorial, a step-by-step guide to key prompting techniques. Real world prompting follows, on putting those techniques into complex prompts. Fourth is Prompt evaluations, about writing production evaluations that measure prompt quality. Tool use closes the sequence and covers implementing tool use in workflows with Claude.